A special education co-teacher needs to rework a colleague's science lesson for her group and wants to know which pieces she should leave intact. A plan from Anthropic's `k12-lesson-plan-creation` skill answers this in its last section, "If you adapt this lesson," which comes after the exit ticket.

The section names the 2–3 parts the lesson depends on. Each is written as the part itself, a noun phrase, followed by a brief reason grounded in three-dimensional learning, meaning the lesson's Science and Engineering Practice, Disciplinary Core Idea and Crosscutting Concept. The lesson's central representation, whether a model, a diagram or a data display, is included with a one-sentence reason for it.

The section appears in science plans for all grade bands, so she can turn to the end of the plan and read it before making changes.